**Worked example: reading a Slack event in a Compliance API remote session transcript**

An entry returned by the Compliance API's Retrieve remote session messages endpoint carries this `delivery` object, which describes a message that the session received outside its own turns:

```json
{
  "type": "poll_event",
  "authority": "human_other",
  "event_kind": "slack_message",
  "sender": {
    "type": "slack_user",
    "user_id": "<Slack user ID>"
  },
  "sent_at": "2026-10-22T09:14:03Z"
}
```

All five fields of a `poll_event` are shown. The `event_kind` value, which can also be null, says that a Slack message was delivered. The `authority` value is `human_other`, one of four classes alongside `human_principal`, `peer_agent` and `world_event`, and the field can be null. It describes how the session treats the event and does not identify the sender.

For identity, look at `sender`. Here its `type` is `slack_user`, a Slack user account, and `user_id` is that account's Slack user ID. The account usually belongs to a person, but an app's bot user has one too, so the type does not prove that a human wrote the message. When the event is an edit or a deletion, the `slack_user` is the message's author.

Other events have other senders: `slack_bot` with a `bot_id`, `subscribed_source` with a `name`, `server` when the server itself sent the event, or `unknown` for a sender that this API version does not describe yet. The whole `sender` is null when the server recorded no single sender, as with a wake-up, reactions from several people, or some bot posts.

The `sent_at` value is the RFC 3339 time at which the Slack message was posted, as the server recorded it. For an event from a subscribed source, it is the time of delivery. It is null when the server recorded no time.